Every time the office manager at a community theater asks Claude for help, she starts by typing the same paragraph: budgets are in one folder, board minutes in another, and grant letters somewhere else. She keeps that paragraph in a note and pastes it in each morning.

Claude Academy has an example about this habit, titled "Teach Claude where your nonprofit keeps everything". Its idea is to tell Claude where things live, once. The example follows an operations lead who is new to Claude as she asks it to learn where her organization keeps everything. Since the person in the example is herself a beginner, it suits someone like the office manager. It appears under "See Claude for Nonprofits in action" in the Claude for nonprofits collection on Claude Academy.